**My manager approved $200 for Claude API speed experiments. Does that mean each request in production can get pricier too?**

No, those are two separate decisions. The $200 is a measuring budget: it pays for the runs that time candidate changes. A cost limit per task says how much more each completed task may cost once a change is in place.

The distinction matters because some latency levers, such as fast mode, cost more money. Unless someone has named a per-task limit or said "speed at any price", the working limit is no extra cost. `/claude-api latency-optimize` follows this rule: a change that costs money is proposed with its price and isn't written into the code until you have chosen a cost limit that covers it. If paying more per task is acceptable, get that limit stated explicitly.